**When `/ide` can't find VS Code**

Connecting the Claude Code CLI to VS Code from an external terminal depends on two conditions. The Claude Code VS Code extension has to be installed, and VS Code has to have open the folder in which you started `claude`. Those are the items to confirm if you type `/ide` and the CLI answers with this message:

```
No available IDEs detected
```